An editor for screenwriters should show an agent's script notes in a side panel as they are produced. The current build sleeps for a minute after starting the job and then asks whether anything has arrived.

Claude Managed Agents delivers agent output as events, and the primary way to receive them in real time is the session's event stream, which uses server-sent events (SSE):

```
GET /v1/sessions/{id}/events/stream
```

Open it with the session's ID and update the panel as events come in. The SDK equivalent, `sessions.events.stream()`, is preferred over hand-rolled HTTP. The stream has no replay, so on every connect or reconnect also fetch `GET /v1/sessions/{id}/events` and dedupe by event ID to cover whatever was emitted while the editor wasn't listening.